A recruiter's developer, Leah, has two pages open in an automated browser: a candidate pipeline board and a calendar. She wants a drag to happen on the pipeline board even when the calendar is the page in front.

In the Claude Messages API's browser toolset, the inputs for `left_click_drag` (press, drag and release) and `left_mouse_down` (press and hold the left button) both accept a `tab_id` naming the tab to act on. The field is optional and can be a string or null. When it is omitted, the action goes to the active tab, which in Leah's case would be the calendar. Naming the board's tab sends the drag there instead; the tab_id below is an example value:

```json
{
  "from": {"type": "coordinate", "x": 120, "y": 400},
  "target": {"type": "coordinate", "x": 620, "y": 400},
  "tab_id": "board-tab"
}
```